Thousands of vinyl listings on a secondhand record shop's site get background notes written through the Claude API. The developer cannot research every release year and producer credit, and wants a signal for which notes deserve a closer look.

Best-of-N verification provides that signal. The developer runs Claude through the same prompt multiple times and compares the outputs. Inconsistencies across the outputs could indicate hallucinations, meaning text that is factually incorrect or inconsistent with the given context. If three runs for one album name two different producers, for example, that credit goes to a person for checking.

A mismatch is a possible sign of a hallucination and not proof of one. Agreement settles nothing for certain either, since this technique, like the others for reducing hallucinations, does not eliminate them entirely. Critical information should always be validated.